A corporate gateway sits between an engineering-spec generator and the Claude API, and it drops any connection well before an hour has passed. Long answers from Claude Fable 5.1 get cut off on the way back.

Resumable Messages fit this setup. The beta feature, turned on with the `resumption-2026-10-08` header and `"resumption": {"type": "enabled"}`, can pause a turn at the server timeout and return a resumption token for the next request. If a request can't run for 60 minutes, shorten the server timeout so that the pause comes sooner, here before the gateway's cutoff. When the response stops with `server_timeout` and `stop_details.resumption` has the type `available`, send the complete blocks back with the token, and the turn carries on.

If the client also limits the time of a whole request, set that client timeout to the server timeout or higher, so that it waits for the response.